**Q: Just confirming: calling a blocking credential refresh directly inside an `async def` gets flagged in anthropic-sdk-python review?**

It does. The repository's own rules in REVIEW.md for anthropics/anthropic-sdk-python report as Important a blocking call made in an `async def` when it is one of three kinds: a subprocess call, a request-signing call or a credential-refresh call.

The finding applies when the call is made outside the two wrappers that REVIEW.md names, `asyncify` (from `_utils`) and `anyio.to_thread.run_sync`. Route the blocking credential refresh through either wrapper and this rule no longer applies. The same approach covers blocking subprocess and request-signing calls in async code.